**Traffic never leaves our network, so surely TLS is optional for an internal MCP server on self-hosted Claude Managed Agents?**

Being internal doesn't earn an exemption. The Model Context Protocol (MCP) server URL that you add to an agent through the MCP connector has to use HTTPS. One case is excused: a host that is a loopback address. A server at a private hostname such as `mcp.internal.example.com`, or at a private IP address that isn't loopback, still needs an `https://` URL.

If your own certificate authority signed that host's certificate, save the authority's certificate as `ca.pem` and give it to your self-hosted server before you allow the host. The host must also be on the `mcp.allowed_hostnames` allowlist before the agent can be saved.